An MBA student opening a sample equity model can't tell which numbers a company reported and which ones were forecast. The column headers hold the answer. In Task 2 (Financial Modeling) of the initiating-coverage skill, from the equity-research plugin in Anthropic's financial-services GitHub repository, the revenue and expense table templates run years across the columns:

```
2021A   2022A   2023A   2024A   2025E   2026E   2027E   2028E   2029E
```

The four years marked "A," 2021A through 2024A, are historical. The five years marked "E," 2025E through 2029E, are projected. This matches the workflow's instruction to place historical years in columns with projected years following. The same header appears on the product, geography and channel revenue tables and on expense tables such as R&D, so a given year sits in the same position in each.